A mobile developer named Priyanka set up a second model to review Claude Code's work on her app, but she cannot tell whether a review happened or what it said.

The transcript shows this. When Claude calls the advisor tool, a deprecated Claude Code feature for consulting a second, typically stronger model, an `Advising` line appears with the advisor model's name while the call is in progress. Once the result returns, the line reports one of three outcomes:

- **Reviewed**: the advisor reviewed the conversation. If it returned readable guidance, `Ctrl+O` displays it.
- **Declined**: the line reads `Advisor declined to advise on this request`. If the advisor gave a reason, `Ctrl+O` shows it.
- **Unavailable**: the call failed, and the line reads `Advisor unavailable (<error_code>)`, with the code that the call returned in place of `<error_code>`.

To read the advice behind a Reviewed line, Priyanka presses `Ctrl+O`.